**I'm new to function calling with Claude. If I define my own `get_weather` function, is there a special fee every time Claude calls it?**

No. A function that you define and run in your own application is a client-side tool, and on the Claude API a request with client-side tools is priced the same as any other request, by input and output tokens. Tool use does add tokens, such as the tool's name, description and schema, and those count toward the cost. The case to watch is server-side tools, which Anthropic runs on its infrastructure. Those can incur additional charges based on their specific usage, beyond the token cost.